Claude for Google Workspace (beta) reads the relevant parts of the open Docs, Sheets, or Slides file, along with whatever is selected, each time a message is sent. Leaving aside content from connectors the user turns on, it has no view of email, calendar, or other Drive files, so outside material must be pasted into the chat or attached. One exception concerns spreadsheets: if the user or admin grants the Sheets permission for native Google charts, Claude can read, change, and delete any spreadsheet the user can open, from all three apps.